**Q: I'm new to the asset-comps skill from Anthropic's life-sciences repo. If I open one of its finished competitive maps, what will I see from top to bottom?**

The template in anthropics/life-sciences starts with a title in this form:

```markdown
# [Asset Name] ([Company]): [Stage] [Mechanism] for [Indication]
```

The headings then come in a set order. Bottom line is first, followed by Main rivals against the asset and Standard of Care Context. Next are the category sections, with names such as "First-Line Therapies" or "EGFR-mutant". Adjacent Mechanisms follows and covers different targets competing for the same patients. The map then continues with Pipeline, Withdrawn/Failed and Competitive Dynamics, and it closes with Gaps and Sources.